Leila's math-coaching app has a side panel that shows the reasoning behind an answer as the Claude Messages API streams it. The panel flickers and ends up holding only a few words, because her code replaces the panel's contents on every update.

Each update is a fragment. A `thinking_delta`, delivered inside a `content_block_delta` event, carries incremental `thinking` text for its content block. To assemble the block's full `thinking` value, she concatenates the `thinking` values of successive `thinking_delta` events. Her corrected Python keeps one string per block `index` and appends to it:

```python
if event["type"] == "content_block_delta":
    delta = event["delta"]
    if delta["type"] == "thinking_delta":
        i = event["index"]
        thinking[i] = thinking.get(i, "") + delta["thinking"]
```

The panel now displays the accumulated string, which grows as the fragments arrive.